**Q: Our Claude Code sessions run with `CLAUDE_CODE_PROVIDER_MANAGED_BY_HOST`, and `SSL_CERT_FILE` in our settings stopped having any effect. Did something change?**

Yes. Claude Code 2.1.300, released October 14, 2026, changed `CLAUDE_CODE_PROVIDER_MANAGED_BY_HOST` sessions to ignore several kinds of variables when they appear in settings: CA-bundle, tool-proxy, git TLS and git config variables. `SSL_CERT_FILE` is one example. There is a narrower rule under Claude Desktop, where these variables are ignored only in project settings. So check two things: whether the session runs under Claude Desktop, and if it does, whether the variable sits in project settings. Outside Claude Desktop, the ignoring isn't limited to project settings.